**Q: Why did anyone bother writing a whole proposal about what MCP tools are called? Seems like bikeshedding.**

There was a practical problem behind it. When SEP-986 was created on 2025-07-16, the Model Context Protocol (MCP) prescribed no format for tool names at all. Implementations filled the gap on their own, picking different separators, different casing and different character sets. According to the proposal, that variety could confuse implementers and users, cause errors when tools were invoked, and make documentation and automation harder. SEP-986 responded by defining allowed characters and a length range. It reached Final status and is kept as a historical record, so the current MCP specification and changelog hold today's authoritative requirements.